Changes pile up at a mobile app startup because Daniel, the lead engineer, is the one everybody waits on to look over new work. His stopgap is pasting each teammate's changes into a chat with Claude and forwarding the comments by hand, which eats up his mornings.

The feature to look at is Code Review, which can be set up for Claude Code, Anthropic's tool for using Claude in the terminal to write, review, and ship code. Code Review is a named feature with its own setup, so Daniel's next step is to follow the Claude Help Center article "Set up Code Review for Claude Code." A separate article in the same collection, "Automated security reviews in Claude Code," has a similar name and covers security reviews.